**Getting marketing work done without leaving the Slack thread**

A marketer who wants a recap, a draft or a lead list can ask for it in the Slack channel where the topic is already being discussed. The request is a message that includes `@Claude`, and both the progress updates and the final output appear in the thread under that message. The channel follows the work: requests from other teams belong in the intake channel, launch questions in the campaign channel, and pipeline questions wherever lead numbers come up. The Anthropic product that works this way is Claude Tag.